A graduate student maintaining his lab's tooling wants the smallest possible request that sets up a new project area in the lab's Anthropic organization. He has been drafting a long JSON payload because he assumes every setting must be filled in.

For the Claude API's Create Workspace endpoint, `POST /v1/organizations/workspaces`, most of that payload is unnecessary. The body has one required parameter, `name`, a string between 1 and 255 characters long. An empty name falls below the minimum, and a 256-character name exceeds the maximum.

```json
{"name": "Protein Folding Experiments"}
```

The other five parameters are optional: `data_residency`, `display_color`, `external_key_id`, `tags` and `user_profile_id`. He can add any of them when he has a reason to, such as `tags` for labeling or `display_color` for the Workspace's color in the Anthropic Console.